**A weekly chore that comes out differently each time**

Three people on an accounts team take turns doing the same Friday reconciliation by hand. Each does it slightly differently, and some weeks it gets forgotten. Their team lead wants it to happen on time and consistently.

Major's Claude Marketplace listing covers this under "Hand off repetitive work." It says the platform lets users "turn manual processes into workflows and agents that run on a schedule and work the same way every time." Major is a platform for internal apps, workflows, and AI agents, and Claude powers its agents.

Two parts of that claim match the team lead's two problems. Running on a schedule speaks to the forgotten weeks. Working the same way every time speaks to the variation between colleagues. The approach is to turn the Friday process into a workflow or agent in Major.